**Q: Claude Tag's Friday digest looks right to me. Anything to check before I forward it?**

Yes, check the open items. For anything the weekly status digest lists as still open, open the ticket behind it and confirm its state before you forward the post. Claude Tag builds the digest on a schedule from the channel's threads and the tickets and pull requests linked in them, and it posts the result in the channel as a draft. If you find an error, reply under the post to correct it. Anyone in the channel can do that, and Claude includes the correction in the next digest.